**Q: We custody at Schwab, so I figured the whole Portfolio Review in Claude for Financial Advisors, performance included, is described as coming from the custodian. Have I got that right?**

Not quite. The plugin's Miller demo, a fictional example of what the `/pre-meeting` skill produces, describes two origins for a real client. Performance, drift and flows are pulled from the portfolio platform, and it names Orion Connect, Addepar or Envestnet/Tamarac. Holdings, balances and flows can also come from the custodian, and it names Schwab. Flows therefore appear on both lists, while performance and drift (the gap between target and actual allocation) are attributed only to the portfolio platform.